A gym's workout generator wraps its TypeScript call in `try`/`catch` and considers bad replies handled. Then a member's plan page crashes later on, reading a property of null.

The app uses `client.messages.parse()`, which validates a Claude API structured output against its schema, with Claude Opus 5.6. In the Python and TypeScript SDKs this method signals unusable output in two ways. Cut-short JSON raises an error. Empty `content` leaves `parsed_output` null. Both can happen with `stop_reason: "schema_enforcement_failed"` on Claude Opus 5.6 and Claude Sonnet 5.6, so the code needs both paths.

```typescript
try {
  const response = await client.messages.parse(request);
  if (response.parsed_output === null) {
    // content was empty
  }
} catch (err) {
  // cut-short JSON is one cause
}
```

The method reads the first `text` block, so use `messages.create()` with server tools.